**When you can't put into words what you liked about an old model**

Some users know that a new Claude model feels different from the deprecated one they valued, yet struggle to name the qualities they miss. Favorite past conversations can stand in for that description. Anthropic's recommendation in this situation is to have Claude look over several of the exchanges the user appreciated most and, drawing on them, draft instructions for itself that the user did not have to articulate alone.